Dmitri works in DevOps and has been handed a Node.js service that creates Zoom meetings and receives Zoom events. He has to fill in the deployment's configuration and wants to know which settings it reads.

The service is based on the orchestrator example in the Zoom plugin's guide "Automatic Skill Chaining: REST API + Webhooks", in anthropics/knowledge-work-plugins. That guide lists six environment variables:

- `ZOOM_ACCOUNT_ID` is sent as `account_id` in the `account_credentials` token request.
- `ZOOM_CLIENT_ID` and `ZOOM_CLIENT_SECRET` are combined into the Basic authorization header for that request.
- `ZOOM_HOST_USER_ID` is required for S2S (server-to-server) meeting creation, and the guide says not to rely on `me`.
- `ZOOM_WEBHOOK_SECRET` is the HMAC key for signature checks and URL validation.
- `PORT` sets where the server listens.

The example falls back to a default for the last one:

```js
app.listen(process.env.PORT || 3001, () => {
  console.log('orchestrator listening');
});
```